Empty thinking text is the expected default on Claude Opus 4.7+, Sonnet 5+, Fable 5/5.1/5.2 and Mythos 5/5.1/5.2. These models omit the display of thinking unless the request asks for it. A C# application that wants to print the thinking through the Anthropic SDK has to opt in on its `MessageCreateParams`, by setting the `Display` property of `ThinkingConfigAdaptive` to `Display.Summarized`.

```csharp
Thinking = new ThinkingConfigAdaptive { Display = Display.Summarized },
```